**Q: Private plugin marketplace, Claude Desktop on 3P. What are my auth options, and can I reuse the gateway credential for a GitHub repo?**

The `credentialKind` field on an `allowedPluginMarketplaces` entry chooses what is sent with a fetch:

- `anonymous`: nothing. Nothing is sent when the field is unset, either.
- `userGit`: the user's Git credential.
- `credentialHelper`: the output of a helper script.
- `inferenceCredential`: the gateway or bootstrap credential.

The gateway credential won't work for a GitHub repository. `inferenceCredential` is allowed only when `source` is `url`, meaning a hosted `marketplace.json`, and that manifest must be on your gateway's or bootstrap server's origin. For a private `github` or `git` source, choose `userGit` or `credentialHelper`.

```json
{ "source": "github", "repo": "acme/plugins", "credentialKind": "userGit" }
```